**A colleague told me Subbly's Claude plugin has archive tools for a lot more than products, including coupons and orders. Can you confirm?**

Your colleague is right. Subbly, the ecommerce platform with a plugin in the Claude marketplace, lists archive tools for bundles, bundle plans, collections, coupons, inventory items, one-time products, orders, plans, subscription products and variants. Their names are:

```
archive_bundle
archive_bundle_plan
archive_collection
archive_coupon
archive_inventory_item
archive_one_time_product
archive_order
archive_plan
archive_subscription_product
archive_variant
```

Products are split across two tools, `archive_one_time_product` and `archive_subscription_product`. Bundles likewise have one tool for the bundle and another, `archive_bundle_plan`, for its plan. Coupons and orders are covered by `archive_coupon` and `archive_order`.